**Q: I'm new to Claude Code plugins. One of mine is installed, but another plugin it depends on is missing. Do I have to track that down by hand?**

Claude Code gained several ways to fill in missing plugin dependencies in April 2026.

Version 2.1.116 (April 20, 2026) made `/reload-plugins` and background plugin auto-update install missing dependencies automatically, drawing on marketplaces you had already added.

Version 2.1.117 (April 22, 2026) added two more routes. Running `plugin install` on an already-installed plugin began installing its missing dependencies instead of stopping at "already installed". The `claude plugin marketplace add` command began auto-resolving missing dependencies from configured marketplaces. Dependency errors in that release also started saying "not installed" with an install hint.